# Worked example: gathering evidence about a Claude Code problem

Priya runs Claude Code through a third-party provider, and a session isn't behaving as her project's CLAUDE.md led her to expect. She wants to investigate and then report it.

**Turning on logs.** She restarts with debug logging enabled:

```
claude --debug
```

Running `/debug` in the session is another way to turn it on. While logging is on, Claude Code writes a per-session log to `~/.claude/debug/`. Had she been investigating `claude remote-control`, she would have looked in `child-logs/`, which holds that command's per-session logs and remains in `~/.claude` even when the `CLAUDE_CONFIG_DIR` variable points elsewhere.

**Reading what the model was sent.** Next she opens the session's transcript, a plaintext file under `~/.claude/projects/<project>/`. Besides her own messages, a transcript can hold what Claude Code sent the model with them: the system prompt, tool definitions, request parameters, and loaded instruction files such as CLAUDE.md. She searches it for the text of her instructions.

**Reporting.** Priya runs `/feedback`. On third-party providers, or when no Anthropic credentials are configured, this command writes a redacted transcript archive to `~/.claude/feedback-bundles/`. The archive is meant for sending to her Anthropic account team, so she forwards it to them.

**Watching the clock.** The debug log, any `child-logs/` files and the feedback archive are all deleted once they are older than `cleanupPeriodDays`, the retention setting that defaults to 30 days. She sends the archive the same week and copies the debug log into her own notes folder.